**Q: What are the ways to get a security check out of Claude Code? Is it only something I trigger by hand?**

There are two routes, and only one of them is manual. The first is the `/security-review` command, which you run inside a Claude Code session whenever you want an on-demand check of your code. The second is GitHub Actions: once the security review action is installed and configured in a repository, pull requests are reviewed automatically when they are opened, without anyone typing a command. Pick the command when you want to check work yourself before committing, and the GitHub action when you want pull requests reviewed as they arrive. Either one should supplement your manual code reviews, not stand in for them.